Clearing linting issues from changed files takes two linter runs in one sample skill among Anthropic's create-cowork-plugin templates. The first, `npm run lint -- --format json 2>&1`, produces the output to work through, and the second confirms that it is clean once the fixes are made. In between, Claude is told to apply auto-fixable fixes directly, follow project conventions for issues needing manual correction, and leave alone anything that requires architectural changes. This is the `fix-lint` skill of the `code-quality` example plugin in the knowledge-work-plugins repository.